**Different reasoning settings for a backup model**

Lena runs a research assistant that retries on a substitute model when the first model declines a request for policy reasons. She wants the substitute to use its own reasoning setup instead of the one chosen for the main model.

In the beta Messages API, `fallbacks` lists substitute models that the server tries in order, and each entry has its own `thinking` field. That field accepts the same four configuration types as the request (`enabled`, `disabled`, `between_tools` and `adaptive`) or `null`.

```json
{
  "fallbacks": [
    {"model": "<fallback model>", "thinking": {"type": "adaptive"}}
  ]
}
```

With `null`, the attempt uses the thinking `type` that the fallback model uses when a request leaves out `thinking`. These rules apply with the `server-side-fallback-2026-07-01` beta header. Some models don't support fallbacks, and a list of fallback models returns a 400 error on them.